A ferry operator's developer wants Claude to consult the company's own timetable service and hasn't yet chosen between the Claude Messages API and Managed Agents. Either way the feature is a custom tool, a function described to Claude and run by the operator's code. What changes is where it is declared and how calls show up.

In the Messages API, the definition travels in the request's top-level `tools` parameter:

```json
{
  "name": "get_sailings",
  "description": "Get today's ferry departure times for a given port",
  "input_schema": {
    "type": "object",
    "properties": {"port": {"type": "string"}},
    "required": ["port"]
  }
}
```

Claude's calls then appear as `tool_use` blocks in the response. In Managed Agents, the tool is declared on the agent with `type` `"custom"`, and each call reaches the application as an `agent.custom_tool_use` event. The first design reads blocks from a response, while the second listens for events.